Every row in a consultancy's session catalog has a blank email address and a blank project. The developer fills the rows from transcript responses alone, using the Compliance API's remote session messages endpoint (`/v1/compliance/apps/sessions/remote/{session_id}/messages`), available to Claude Enterprise organizations.

The blanks are expected. That response holds a `session` envelope, which is an object describing the session, next to the paginated `data` array of messages and `next_page`. On this endpoint the envelope always sets `user.email_address`, `started_by_user`, and `claude_project_id` to `null`. The fix is to read those three values from the remote session list endpoint, `GET /v1/compliance/apps/sessions/remote`, and join them to the transcript on the session's `id`. The `scheduled_task_id` field is different: it has the same value in the envelope as on the list endpoint, so either response can supply it.